**`access: read_only` on the daily-brief `state` store**

Setting `access: read_only` on the `state` memory store turns a run of the daily-brief agent into a dry run. Daily-brief is a Claude Managed Agents quickstart in anthropics/claude-quickstarts that posts a morning brief to Slack. The setting goes in `deployment.md` and takes effect once applied.

```yaml
access: read_only
```

With it in place the agent posts nothing, prints the brief in its final message, and cannot move a bookmark, the record of where each Slack channel or repository was last read.